**Q: I figured `--permission-mode auto` just approves any tool call Claude makes in the action. True?**

Not according to the CLAUDE.md of anthropics/claude-code-action. With `--permission-mode auto` passed in `claude_args`, a tool call that needs permission and is not covered by the allowed tools runs only if Claude Code's safety review passes it. The same file still tells contributors to allow only the tools a job needs and to keep any `--disallowedTools` list a step has.

The model version matters as well. Auto mode needs `claude-opus-4-6` or a newer model. On an older model, Claude Code falls back to its default permission mode.